The Account tab in Claude for Government answers two questions: who you are signed in as, and what access you have been given. Anyone who holds a Claude for Government account can use it. Nothing on the tab can be edited, because every detail it lists is read-only. When something there looks wrong, the correction has to come from someone else, such as your organization's owner or the team that runs your agency's directory, depending on the field.